**Q: How can I tell whether our organization has blocked PR Steward for me or for a repo? And who can undo that?**

Have the pull request's author open their PR Steward settings page at https://claude.ai/settings/claude-code#pr-steward. The page shows a banner when your Claude organization has turned off PR Steward. A banner also appears when the GitHub account that the author connected there is excluded.

If Claude Code's PR Steward is off for the repository or for the author's GitHub account, the fix needs someone with an admin role. Ask an Owner or a Claude Ship admin of your Claude organization. For a repository, they add the repository. For an account, they change which authors PR Steward works for.